**Q: I'm new to this. Once my custom skill is uploaded to Claude, how do I try it out and read the answer?**

Send a realistic prompt with sample data, then print the text that comes back. The Claude Cookbook custom skills tutorial (October 15, 2025) tests its Financial Ratio Analyzer with an income statement, a balance sheet and market data, followed by a request for key ratios and analysis. With the Anthropic Python SDK, where `test_prompt` holds that text:

```python
response = client.beta.messages.create(
    model="claude-sonnet-5-5",
    max_tokens=4096,
    container={"skills": [{"type": "custom", "skill_id": skill_id, "version": "latest"}]},
    tools=[{"type": "code_execution_20250825", "name": "code_execution"}],
    messages=[{"role": "user", "content": test_prompt}],
    betas=["code-execution-2025-08-25", "files-api-2025-04-14", "skills-2025-10-02"],
)
for content in response.content:
    if content.type == "text":
        print(content.text)
```

The loop checks each block's type and prints `content.text` only for text blocks.